**Q: Who decides whether an `ask` call goes ahead when the Claude Managed Agents SDK session tool runner is serving my custom tools? Does it verify that the approval came from me?**

You decide, and the runner doesn't check the sender. The session tool runner (Python, TypeScript and Go SDKs) executes custom tool calls, but your own event loop still allows or denies each call whose `evaluated_permission` is `ask`, by sending a `user.tool_confirmation`. Keep that logic even if your tools use the `auto` permission policy, since `auto` can return `ask` too.

The runner acts on a call's first confirmation, whoever sent it. An agent that can reach your API credentials can therefore approve its own call, so keep those credentials out of the agent's reach.